**First time building on the Claude API, so apologies if this is basic. My tutoring bot's conversations can run for hours and will probably outgrow the context window. What's the built-in answer?**

Look at compaction. It is designed for conversations that are likely to reach or exceed the context window limit, which describes a tutoring session lasting hours.

With compaction, earlier context is summarized into a compaction block. The summarizing happens server-side, so your application doesn't produce the summary itself.

One warning: how your code handles `response.content` is critical when compaction is in use, so learn the required handling and check that part of your conversation loop before shipping. Compaction also works only within a session. If the bot must remember a student across sessions, that job belongs to memory.